A game studio has an internal dashboard that shows where Anthropic sends notifications about its organization. The dashboard's service account key reads the list without trouble, but a new button that replaces an endpoint's signing secret doesn't work.

The account's organization role decides this. For organization webhooks (beta, Claude API), role-based permissions apply to personal keys, service account keys, and `org:admin` access tokens that aren't scoped to a non-default workspace:

- Listing or getting webhook endpoints takes the `developer` or `admin` role.
- Creating, updating, or deleting endpoints, or replacing a signing secret, takes `admin`.

The studio's service account has the `developer` role, which is enough for the read-only view. The new button needs a credential for an account with `admin`, or an Admin API key, which can make every endpoint management request.